**Migration note: Claude's between-tool notes disappear after a model upgrade**

A team moves its tool-using agent on the Claude API to Claude Sonnet 5.5, and the activity panel, which prints every `text` block, goes almost silent. On the earlier model, the short notes that Claude wrote between tool calls arrived as `text`. On newer models these notes are progress updates (beta), and they arrive as `thinking` blocks.

The change applies to Claude Fable 5.2, Mythos 5.2, Fable 5.1, Mythos 5.1, Fable 5, Opus 5.6, Opus 5.5, Sonnet 5.6 and Sonnet 5.5. Every other model still writes such notes as `text` blocks.

The panel is not completely silent because Claude Sonnet 5.5, like Claude Opus 5.6 and Claude Sonnet 5.6, splits notes by length. A remark of a sentence or two remains `text`, and only a longer note becomes a progress update. The panel therefore has to read both block types.

Reading `thinking` blocks is not enough on its own. These models default to the thinking `display` value `"omitted"`, which returns update blocks with no text. The team has two ways to get text that is known to be an update:

1. Set `display: "updates"` and send the `thinking-display-updates-2026-08-18` beta. Any `thinking` block that carries text is then a progress update. If the beta is left off, the request fails with a 400 `invalid_request_error`, exactly as it would for an unknown `display` value.
2. On Claude Sonnet 5.5, set thinking `type: "between_tools"`. This needs no beta, `thinking` blocks with text are again all updates, and the response includes no reasoning blocks.